**When an API endpoint or a helper script changes**

A change to a service's API endpoint can touch two places in an @claude plugin. The matching `references/*.md` file needs an update, and so does `SKILL.md` whenever it documents that operation. An edited script has a different requirement, which is a test against the real service ahead of the pull request. Both rules come from the guidance on modifying existing plugins in the GitHub repository anthropics/claude-tag-plugins.